**Q: I'm new to Claude Code. Do I have to open a full chat session every time I want to check that Claude uses my MCP server's tool?**

You don't. `claude -p` runs a single prompt without opening an interactive session and prints the answer. It needs a signed-in account to send the prompt. With an MCP server registered as `quickstart` that offers a `roll_dice` tool, run this from the folder where you registered it:

```bash
claude -p "Roll three 20-sided dice using the quickstart server and tell me each roll and the total." \
  --allowedTools "mcp__quickstart__roll_dice"
```

Claude calls the server and prints the rolls it got back along with their total. The `--allowedTools` flag lets it call that tool without stopping to ask you.